Out of habit, Bernadette has put a diploma, a neat look and five years on the job into the requirements for a technician at her appliance repair business. She isn't sure she could explain those items to someone she turned down.

The hiring-screener skill in Anthropic's Small Business plugin includes a worked sample rubric (a list of what the job actually requires) for a Commercial Service Tech at an example company, Okonkwo Mechanical. It lists items such as EPA 608 Universal certification and commercial rooftop unit experience. It deliberately has no degree, no "professional appearance," and no minimum years figure that would exclude a strong two-year tech. Everything on it is something the owner would defend out loud to the person he did not hire. Bernadette can apply that test to each of her three habitual lines and remove any that she couldn't defend.